A Claude Managed Agents session should start from only one type of kickoff event. A developer who wants a graded competitor-pricing report should not also send an opening chat message describing the task. When the job is one checkable deliverable, the choice is `user.define_outcome`, which brings a description and a grading rubric. The other option is `user.message`, and the two are never combined as a kickoff.